Usage report time buckets, represented in the Anthropic Go SDK (anthropic-sdk-go) by `anthropic.BetaAnalyticsUsageReportTimeBucket`, are what GET /v1/organizations/analytics/usage_report returns. They arrive in a `*pagination.ReportPageCursor` rather than a `*pagination.PageCursor`. The beta organization analytics method that sends this request from Go code is `client.Beta.Organization.Analytics.UsageReport.List`.

```go
// client is the SDK client and ctx is a context.Context.
// query is an anthropic.BetaOrganizationAnalyticsUsageReportListParams value.
report, err := client.Beta.Organization.Analytics.UsageReport.List(ctx, query)
// report is *pagination.ReportPageCursor[anthropic.BetaAnalyticsUsageReportTimeBucket]
```